Before shipping a login button that uses Claude accounts to real customers, weigh one caveat: the feature might not be suitable for production. A request that works now could need changes later, since endpoints, parameters and behavior are all subject to change during the beta. The governing terms are the developer's agreement with Anthropic, such as the Commercial Terms of Service, plus the Service Specific Terms. This prerelease status is what the label Beta Service on signing in with Claude denotes.